**Telling subagent messages apart from the main conversation in a Claude Code stream**

When Claude Code runs non-interactively with `--output-format stream-json`, output from subagents and from skills running in a subagent is mixed into the stream as `assistant` and `user` messages. The message type therefore does not reveal the origin. The field to read is `parent_tool_use_id`: `null` marks the main conversation, and any other value points to the subagent or skill run that the message belongs to.